**What fields go in the body when creating a version or a component in Jira Cloud? I keep mixing up how each one refers to the project.**

The two calls name the project differently. A version is created with `POST /rest/api/3/version`, and its body uses `projectId`, along with `name`, `description`, `startDate`, `releaseDate`, `released` and `archived`. The example in the jira-api skill of Anthropic's claude-tag-plugins repository shows `"released":false` and `"archived":false`.

A component is created with `POST /rest/api/3/component`, and its body uses `project`, along with `name`, `description`, `leadAccountId` and `assigneeType`. So the Jira Cloud REST API expects `projectId` for a new version and `project` for a new component, and both take `name` and `description`.